Jun, a security operations engineer at an online travel company, watches everything from his team's own tools. Once a week he logs in to Claude to see how the company's Claude Enterprise settings compare with Anthropic's recommendations, then retypes the results into a dashboard. He would like the data to arrive without him.

Those results come from the security center ("Security posture" in Organization settings), and they can be read by code. When Compliance API is enabled for the organization, Jun can read security center data programmatically and feed it into his security tools. Having Compliance API enabled is the condition for that programmatic access.

Status changes have a signal of their own. Whenever the status of a control changes, an event goes to the organization's activity feed, which gives Jun a place to notice the change.